**Telling MCP extensions apart by name**

Each Model Context Protocol (MCP) extension needs a name that no other extension shares, and that name has two parts separated by a slash: a vendor prefix followed by the extension's own name.

```
io.modelcontextprotocol/oauth-client-credentials
com.example/websocket-transport
```

Dropping the prefix is not allowed, which is the only difference from the rules for `_meta` keys that these names otherwise follow. SEP-2133, created 2025-01-21 and preserved as a Final record of the accepted design, called this `{vendor-prefix}/{extension-name}` string the extension identifier.